Chaining prompts, tool use, and search and retrieval were given a place outside the nine numbered chapters of Anthropic's GitHub course on prompting Claude. These three more advanced methods are gathered in an appendix that comes after the final chapter. Its title is "Beyond Standard Prompting," and it closes the Prompt Engineering Interactive Tutorial, which was written for models that have since been retired.